**Keeping a noisy background job out of Claude SDK traces (C#)**

Imagine a .NET worker whose bulk job makes many Claude API calls and clutters the trace view, while its interactive calls should still be traced with OpenTelemetry. The Anthropic C# SDK handles this per client: give the bulk job a separate `AnthropicClient` whose spans are disabled. The initializer that does it is `OpenTelemetry = false`.

```csharp
AnthropicClient client = new();                                // interactive calls
AnthropicClient quietClient = new() { OpenTelemetry = false }; // bulk job, spans off
```